**Read-only, edit or full access**

Read-only, edit and full access are the three levels a user can choose from to set how much Claude may do in a Softr workspace. The level is selected for each workspace at the time of connecting. In addition, whatever Claude does is carried out under the user's own permissions. These rules govern the Softr connector for Claude.